**How to start using interactive connectors in Claude**

Interactive connectors, which Anthropic introduced on January 26, 2026, let a work tool open inside a Claude conversation. They are also called MCP Apps, after the Model Context Protocol extension they run on.

1. **Check the plan and platform.** Anthropic offers interactive connectors on the Free, Pro, Max, Ultra, Team and Enterprise plans. They work in Claude on mobile, on the web and on desktop, and Claude Cowork has them as well.
2. **Open the directory.** Go to claude.ai/directory.
3. **Connect an app.** Choose from the apps under the "featured" section and connect the ones you want.
4. **Use the tool in a conversation.** What you can do depends on the app. Box and Slack show two different kinds of work.

With Box connected, you can search for files and preview documents inline. From there you can extract insights and ask questions about your content.

With Slack (from Salesforce) connected, you can search and retrieve Slack conversations to gather context, then generate a message draft. The draft appears in a formatted preview, where you can edit it and format it your way. You review the message before you post it, and it can be sent without switching tabs.